**Q: How do I switch off web search and page fetching for a Claude Managed Agents agent in Java?**

Disable the two web tools, `web_fetch` and `web_search`, on the agent toolset when you create the agent. Each tool has its own config class in `com.anthropic.models.beta.agents`, and each gets its own `.addConfig(...)` call with `.enabled(false)` on the `BetaManagedAgentsAgentToolset20260401Params` builder:

```java
var agent = client.beta().agents().create(AgentCreateParams.builder()
    .name("Coding Assistant")
    .model(BetaManagedAgentsModel.of("claude-opus-5-6"))
    .addTool(BetaManagedAgentsAgentToolset20260401Params.builder()
        .addConfig(BetaManagedAgentsWebFetchToolConfigParams.builder().enabled(false).build())
        .addConfig(BetaManagedAgentsWebSearchToolConfigParams.builder().enabled(false).build())
        .build())
    .build());
```

`BetaManagedAgentsWebFetchToolConfigParams` covers `web_fetch`, and `BetaManagedAgentsWebSearchToolConfigParams` covers `web_search`. Include both lines to turn both tools off. The recommended practice is to set `enabled` to true only for a job whose description calls for the web.